After dropping to the Free plan, you may hear that a Claude Code session you shared earlier no longer opens. There's no need to share again or send out a new address. Returning to a Max, Ultra, or Pro plan brings the original link back with nothing else to do. This downgraded-plan behavior applies to sessions shared with **Public** visibility.